Anyone who wants to find when technical discussion and proposal review on Tasks and events take place in the Model Context Protocol (MCP) community can check meet.modelcontextprotocol.io, where the meetings appear. The slot to look for runs 30 minutes and recurs every week. It is called the Working Session, and the MCP Tasks and Events Working Group holds it.